**Silent tool-calling steps as a signal**

A silent tool-calling step is a step in which a Claude agent calls a tool and sends no progress update. An application on the Claude API can keep a count of these steps, and the count tells it when the agent has become quiet. In Anthropic's example of the technique, the application acts on the count by sending a turn-scoped system message that asks Claude for an update.